**Where `hello.txt` lands on each kind of worker host**

`hello.txt` is the test file for a Claude Managed Agents (beta) self-hosted sandbox. Send the session the task 'Write the output of "uname -a" to hello.txt in your working directory.' and read the result on the worker host. With the `ant` worker started on `/workspace` (Linux) or `~/workspace` (macOS), use the matching command:

```bash
cat /workspace/hello.txt    # Linux
cat ~/workspace/hello.txt   # macOS
```

On Claude Models on Google Cloud (Anthropic managed), look in your own worker's working directory. Contents describing your host's kernel confirm that tool calls executed there.